Anthropic's aia-generation skill, found in the ai-governance-legal plugin of the claude-for-legal repository, hands its AI impact assessment results to product and engineering as a conditions list with owners and deadlines. The skill rules out a vague item like "add oversight." It asks instead for wording such as "add a human review step before any automated email is sent, owner: [product lead], before launch." That example states the action, the person responsible and the timing.